A product manager at a real-estate agency has been typing made-up properties into a spreadsheet to try out a Claude prompt that writes listing blurbs. Inventing rows by hand is tedious.

In Claude Academy's "Claude with Amazon Bedrock" course, the Python `PromptEvaluator` class has a `generate_dataset` method that creates test cases for a prompt. It needs three things: `task_description`, explaining what the prompt should do; `prompt_inputs_spec`, specifying the inputs the prompt requires; and `num_cases`, the number of test cases to generate.

```python
evaluator = PromptEvaluator(max_concurrent_tasks=3)

dataset = evaluator.generate_dataset(
    task_description="Write a short listing description for a single home",
    prompt_inputs_spec={
        "bedrooms": "Number of bedrooms",
        "neighborhood": "Neighborhood of the home"
    },
    num_cases=3
)
```

This call asks for three test cases built around the two inputs that the listing prompt uses, in place of the spreadsheet rows.